**Test plan: does our agent survive a sandbox replacement?**

*Scope:* self-hosted Claude Managed Agents on Kubernetes or Docker Compose, where a sandbox (the environment that runs the agent's commands) stops after about 1 hour even mid-turn. The limit can't be changed by any setting, so the test needs a turn that runs past the hour.

*Setup:* early in the turn, have the agent write one marker file to `/workspace` and another to `/tmp`, start a background command, and then keep working.

| Check | Expected result in the new sandbox |
| --- | --- |
| The turn | Continues |
| Client event announcing the switch | None |
| Delay before work resumes | Usually within about 2 minutes on Docker Compose, about 6 minutes on Kubernetes |
| Marker in `/workspace` | Present |
| Partial files that the interrupted tool call left in `/workspace` | Present |
| Marker in `/tmp` | Missing |
| Background command | Not restarted |
| Changes to memory stores that the old sandbox had not saved | Lost |

*Interrupted tool call, two cases:* a call that was running at the cutoff starts over from the beginning. If your client had approved that call, it returns an error instead. Run the test once for each case.

*Pass criteria:* the repeated call copes with its own leftovers in `/workspace` and causes no harm by running twice, and the agent uploaded or pushed its work during the turn.

*Teardown:* archive the test session before deleting it. Deleting directly loses any memory store changes that the sandbox hasn't saved, and archiving first gives it time to save them.